**Call sheets from a screenplay, in two organizations**

A freelancer wrote a tool that reads a screenplay and lists the cast, props and locations for each scene. It runs on Claude Fable 5.2 and returns a fixed JSON shape. A production company wants to run it under its own account, which is a CMEK organization.

Claude Fable 5, 5.1 and 5.2 and Claude Mythos 5, 5.1 and 5.2 all support structured outputs, the Claude API's name for JSON outputs and strict tool use. The exception is a CMEK organization, where neither feature is available for Claude Fable or Claude Mythos models.

The company's copy of the tool therefore needs three changes. It leaves `output_config.format` out of the request, it removes `strict` from every tool definition, and it validates Claude's output in its own code before building the call sheet. The freelancer's version outside CMEK can stay as it is.